**Seer and documentation tools in the Sentry connector**

The Sentry connector for Claude includes a tool called `analyze_issue_with_seer`, which is for analyzing an issue with Seer. Its Claude marketplace listing mentions Seer in the description too, saying that the connector can trigger a Seer Issue Fix run to generate root cause analysis. Two documentation tools, `search_docs` and `get_doc`, follow it at the end of the connector's list of 20 tools.